AWS KMS, Google Cloud KMS, and Azure Key Vault are the services that can hold a customer-managed encryption key (CMEK). This is your own key, which wraps the data keys Anthropic uses to encrypt your stored data, and it remains in whichever of the three you pick. The cloud provider might charge you for the key.